Tracing how a Taiwanese statute changed, and why the legislature said it made each change, calls for the law's complete amendment history together with that stated reasoning. Both are available, along with Taiwan's constitutional interpretations, precedents and court judgments, through an open data service in the Claude marketplace called Twinkle Hub.